**Archiving an MCP tunnel in the Claude API is a DELETE on the tunnel's URL, right?**

No. In the Claude API's organization MCP Tunnels endpoints, Archive Tunnel is a POST request, and it goes to an `archive` sub-path beneath the tunnel rather than to the tunnel's own URL:

```
POST /v1/organizations/tunnels/{tunnel_id}/archive
```

Here `{tunnel_id}` stands for the ID of the tunnel being archived. The plain path `/v1/organizations/tunnels/{tunnel_id}` is documented with GET, as the Get Tunnel endpoint. Keep in mind that Archive Tunnel is marked Deprecated in the Claude API reference, as are the other endpoints under `/v1/organizations/tunnels`.